**Q: I've been reading through the anthropics/claude-code workflows and got confused. The Claude Code action seems to pick its own permission mode for `@claude` mentions, but the workflow sets one as well. Which one wins?**

The workflow's setting wins. In anthropics/claude-code, the `claude.yml` workflow is the one that answers `@claude` mentions. For those mentions, the Claude Code action itself sets `--permission-mode acceptEdits`. The workflow also passes `--permission-mode auto` in its `claude_args` input, and the repository's `CLAUDE.md` explains that this flag comes after the action's flag and replaces it. The order is:

1. `--permission-mode acceptEdits`, set by the action.
2. `--permission-mode auto`, from the workflow's `claude_args`, which replaces the first.

So `claude.yml` is set up to handle mentions in auto permission mode.